**Inscribe's Path with Claude, in Four Stages**

Anthropic's case study of Inscribe, a company whose AI Risk Agents automate risk management for banks and fintechs, can be read as a sequence running from a mission to future plans. Conor Burke, Inscribe's CTO and co-founder, is quoted at each stage.

**Stage 1: Mission.** Burke said the company aims to create "instant trust in financial services" and to unlock "superhuman abilities for risk teams with AI."

**Stage 2: Evaluation and choice.** Inscribe assessed AI technologies and settled on Claude because of its speed, accuracy and privacy measures. Burke pointed to performance, low latency and the ability to scale costs according to the complexity of a task. He also said that Claude's approach to data privacy matched Inscribe's need to protect sensitive financial information.

**Stage 3: Effects beyond speed.** The case study credits Inscribe's tools with expanding access to financial products for underserved populations, because they lessen dependence on traditional credit metrics. Burke said Inscribe is working toward increased fairness for people "who are creditworthy but often overlooked," and he named three groups: thin-file, unbanked and credit-invisible individuals.

**Stage 4: Plans.** At the time of the case study, Inscribe intended to add to its suite of AI Risk Agents, automating and improving workflows in fraud, credit and compliance. Burke stated the goal as follows: "We're driving towards mass adoption of AI in financial services, helping the industry achieve the full potential of digital transformation." The company regarded its partnership with Anthropic as key to staying at the forefront of AI innovation in the financial sector.